**Archiving a Workspace with AWS credentials**

An AWS access key ID, secret access key and session token authenticate this curl command, which archives the Workspace whose ID is in `$WORKSPACE_ID`:

```bash
curl https://aws-external-anthropic.$AWS_REGION.api.aws/v1/organizations/workspaces/$WORKSPACE_ID/archive \
    -X POST \
    -H 'anthropic-version: 2026-10-21' \
    --aws-sigv4 "aws:amz:$AWS_REGION:aws-external-anthropic" \
    --user "$AWS_ACCESS_KEY_ID:$AWS_SECRET_ACCESS_KEY" \
    -H "x-amz-security-token: $AWS_SESSION_TOKEN" \
    -H "anthropic-workspace-id: $ANTHROPIC_AWS_WORKSPACE_ID"
```

The key pair goes to `--user`, `--aws-sigv4` performs the AWS SigV4 signing, and two headers carry the session token and `$ANTHROPIC_AWS_WORKSPACE_ID`. This is how the Archive Workspace endpoint is called on Claude Platform on AWS.